To move Claude Code off a Claude apps gateway and onto your organization's Enterprise Admin Console settings, the developer starts by checking their own settings. Where `forceLoginMethod` has the value `gateway`, both that key and `forceLoginGatewayUrl` must be removed first. Next, the developer logs out from the terminal with `claude auth logout` and repeats the sign-in to the organization. These steps resolve the case, seen on computers with no managed settings, in which sign-in reports `Claude Code still uses the gateway at`.